Under zero data retention, or any other restricted compliance configuration, an organization can still send `DELETE` requests to the Claude Tag API, but none of its `POST` requests go through. There is no carve-out for a `POST` that merely clears a value: it is refused like the rest. Each refusal has status `403` and the error code `compliance_configuration_restricted`, and the remedy is to ask the Anthropic account team. This applies to the Claude Tag API beta, which is for Claude Enterprise organizations only.